A florist has spent ten minutes hunting for adjectives. She wants Claude to build an order board that resembles an app on her phone she loves, but "airy", "modern" and "kind of soft" don't capture it.

A picture solves her problem faster than more words. She can take a screenshot of the app she admires, upload it to her Claude conversation and write, "Make it feel like this." The screenshot serves as a quick visual reference, and it gives Claude more to work with than an aesthetic described from scratch. She still explains what the order board should track and which features it needs, while the uploaded image carries the direction on look and feel.